Cleaning up his Claude Code setup, Arjun tries to turn off a plugin he rarely calls directly. The command refuses, and he wonders why.

Since Claude Code 2.1.143, plugin dependencies are enforced. `claude plugin disable` refuses when another enabled plugin depends on the one being disabled. Along with the refusal, it shows a copy-pasteable disable-chain hint, which Arjun can use to disable the chain of plugins involved. Enforcement works in the other direction too: `claude plugin enable` force-enables transitive dependencies, meaning the plugins a plugin needs and the ones those need in turn. If Arjun later enables a plugin that relies on the one he removed from use, Claude Code turns that dependency back on as part of the same command.